A solo founder is adding a "crunch these numbers" feature to a budgeting app. Claude should write a short program, run it and report the totals. He tried running the generated code in containers of his own and found that maintaining them ate his week.

The code execution tool on the Claude API is designed for running code in a sandbox that the developer doesn't want to manage. It is a server-side tool: the sandbox is an Anthropic-hosted container, and it comes with built-in file and bash sub-tools, so Claude can work with files and run shell commands inside it. No client-side execution is involved, so his application never runs the code. He declares the tool in the request's `tools` parameter and retires his home-made containers.